A project-scoped install of the Regulatory Counsel Plugin can read files only in its current directory, which matters to users who keep documents in Downloads, Documents or Dropbox. If the working directory is inside a project, Claude is to flag this possibility a single time and have the user choose between continuing (and moving files into the folder) and pausing to reinstall user-scoped per QUICKSTART.md. Nothing is said when the working directory is the user's home directory. This is the install scope check of `cold-start-interview`, the setup skill of `regulatory-legal` in anthropics/claude-for-legal.